A sales analyst has a Claude Code routine that builds a summary page on a schedule. She doesn't want the run waiting for her approval while she is away, and with well over 50 published pages, she also wants Claude to list more of them at once.

Claude Code 2.1.292 changed scheduled and Run now routine runs to publish a new artifact that only the user can see without asking for approval. The exception is artifacts that request connectors or other access, which still ask. Her summary goes out unattended if it is visible only to her and requests no such access.

The release also improved the Artifact tool's listing. Claude sees how many published artifacts she has and can list up to 200 at once instead of 50.